Label reads in the beta file checks of Claude Enterprise Inference hooks don't always complete: Anthropic can skip one or pause them, one can be slow or fail, and a file can be crafted to break the read. An AI security server that refuses uploads in this situation will sometimes stop harmless files. One that accepts them lets files with Microsoft Purview labels through on every skipped or failed read, pauses included. During a pause, files able to hold a label report the answer for this situation, `not_checked`, in `sensitivity_labels.type`.